Sofia is adding a Stop button to a web app in which Claude works through a multi-step task with tools. The run has already been created by the time the button is wired up, and she needs later API calls and tool executions to receive the cancel signal.

In the Anthropic TypeScript SDK, the tool runner method `BetaToolRunner.setRequestOptions()` updates request options, such as headers or an abort signal, for future API calls and tool executions. It accepts an object directly, or a mutator function that receives the previous options so that they can be preserved:

```ts
const controller = new AbortController();

// Direct update
runner.setRequestOptions({ signal: controller.signal });

// Keep existing options
runner.setRequestOptions((prev) => ({
  ...prev,
  signal: controller.signal,
}));
```

Sofia's runner already carries custom headers, so she picks the mutator form and connects the button to `controller`.